Someone using the TRES Finance plugin for Claude Code might ask only to "run a commit", to "validate balances" or to "add wallets", with no mention of onboarding. Each of those has a dedicated skill: tres-data-collection-commit for the commit, tres-asset-balance-validation for balances and tres-wallets-upload for wallets. Those skills take such stand-alone requests in place of tres-onboarding, which is reserved for the full pipeline.